A Claude Enterprise admin who wants unified Claude (chat and Claude Cowork combined) held to Sonnet and Haiku models, with new sessions beginning at a low effort level, gets both effects from a single setting. Its reach can be the whole organization or only chosen custom roles, and it leaves products other than unified Claude unchanged. The setting is called Efficient mode.